What should a developer copy after building an agent visually: a request, or identifiers? Either is available. The request is the API equivalent of the configuration, displayed while the fields are being filled in, and it can be pasted into code. The identifiers are the finished agent's ID and the environment ID, which code references at session creation. Both options come from the agent builder in the Claude Console for Claude Managed Agents, a beta feature.